Asking for clarification, or for more context about the desired format, is what Claude is told to do when a requested type of internal communication matches none of the existing guidelines. Those guidelines are files in an `examples/` directory that give instructions on formatting, tone and content gathering for writing such as company newsletters and FAQ answers. The instruction to ask applies under that no-match condition, and it comes from internal-comms, Anthropic's skill for writing internal communications, published in the anthropics/skills repository on GitHub.